**Counting handovers and usage in a non-streaming Claude reply**

To learn how many times a refused non-streaming request was handed to another model, count the `fallback` blocks at the start of the message. Treat `usage` with care, as it describes the final request. The count is unreliable in PHP, where a retry sent without a credit token leaves no `fallback` block; a retry with a token gets its block there, plus `usage.iterations`. The blocks are added by the client-side refusal fallback middleware, which is in beta in the Claude SDKs.